**Corporate launcher support in Claude Desktop on 3P**

A corporate launcher is the program through which an organization starts Claude Code. Claude Desktop on 3P can route its Code sessions through that same launcher when the session runs on a macOS or Linux device, or on a macOS or Linux host reached over SSH. Three kinds of session are exceptions and start without a launcher: a session on a Windows device itself, a session in WSL, and a session on a Windows host over SSH.